**Comparison: Four Ways Claude Can Handle Its Own Context**

Anthropic's article "Agent Harness Design: 3 Patterns for Harnessing Claude's Intelligence" (April 2, 2026) describes several mechanisms for managing Claude's context window. The four below differ in what they do to it.

| Mechanism | Effect on context |
|---|---|
| Skills | Claude loads task-relevant instructions when they are needed |
| Context editing | Stale or irrelevant content is selectively removed |
| Subagents | Work on a specific task is isolated in a fresh context window |
| Compaction | Claude summarizes its past context to keep continuity on long-horizon tasks |

**Skills** answer a scaling problem. Anthropic argues that pre-loading system prompts with task-specific instructions fails to scale across many tasks, since each added token depletes Claude's attention budget and rarely used instructions are wasteful. A skill's YAML frontmatter is a short description that is pre-loaded into the context window. Claude can progressively disclose the full skill by calling a read file tool if the task calls for it.

**Context editing** is, in Anthropic's description, the inverse of skills. Skills let Claude assemble its context window, while context editing takes out material such as old tool results or thinking blocks.

**Subagents** let Claude fork off a task. On BrowseComp, a web-browsing benchmark for agents, Anthropic reported that the ability to spawn subagents improved Opus 4.6's results by 2.8% over the best single-agent runs.

**Compaction** serves long-running agents, which can exceed a single context window. The article questioned the common assumption that memory systems should rely on retrieval infrastructure around the model, and said much of Anthropic's work had focused on simple ways for Claude to choose what to persist, such as compaction and a memory folder. On BrowseComp, Sonnet 4.5 stayed at 43% whatever the compaction budget, Opus 4.5 scaled to 68%, and Opus 4.6 reached 84% with the same setup.